How a plugin got turned on decides which Claude Desktop release a Code session needs before Claude can read that plugin's files outside the folders in `allowedWorkspaceFolders`. If a user installed it from a marketplace and `disableSideloadFlags` is `true`, the device needs 7.37095.0 or later. If a macOS configuration profile for Claude Code or an `HKLM` registry policy enabled it, the minimum is 5.1231.0. A plugin enabled through a Claude Code managed-settings file has the lowest requirement, Claude Desktop 4.23118.0.